**Retiring a homemade sandbox**

A wind farm monitoring startup maintains its own server so that Claude can analyze turbine readings, with one hand-written tool for running commands and another for saving scripts. The team would like to stop maintaining both.

Claude Platform's code execution tool covers the two jobs in a sandboxed container that the API runs server-side. Its definition takes no additional parameters. In the Python SDK:

```python
response = client.messages.create(
    model="claude-opus-5-6",
    max_tokens=4096,
    messages=[{"role": "user", "content": "Run code to simulate a week of turbine output"}],
    tools=[{"type": "code_execution_20250825", "name": "code_execution"}],
)
```

That single entry automatically gives Claude two sub-tools. `bash_code_execution` runs shell commands, and `text_editor_code_execution` views, creates, and edits files, including code. One limit matters when migrating: the container has no internet access, so only pre-installed libraries are available and nothing can be downloaded at runtime.